Dolly's Claude-powered teaching platform produced two headline results, according to Anthropic's case study on the company. Marking time for digital quizzes and assessments fell by 60-70%. Each teacher saved 8-10 hours per week, counted across multiple classes. Dolly serves UK teachers and runs Claude in Amazon Bedrock. The marking figure applies to digital assessments specifically.